Every message sent to a city's pothole-reporting bot must end in a filed ticket, so its requests oblige Claude to call a function. The developer reuses those settings in an early, no-reply request meant to load the function descriptions before the morning commute, and receives `invalid_request_error`.

The conflict is between forced tool use and cache pre-warming on the Claude Messages API. A pre-warm sets `max_tokens: 0`, so the API reads the prompt, writes the prompt cache and returns without output. A forced tool call is output, which a zero-token budget cannot produce. Both forcing forms of `tool_choice` are rejected on such a request: `{"type": "any"}` and `{"type": "tool", ...}`.

The pre-warm should leave out the forced `tool_choice` and keep `"cache_control": {"type": "ephemeral"}` on the last entry of `tools`. Its `usage.cache_creation_input_tokens` confirms that a write occurred, and `cache_read_input_tokens` on the next real report shows whether it was reused.